**Two Compliance API errors, same status, same type. How do I distinguish them?**

Look for `error.details.error_code` in the JSON body. A few Claude Compliance API responses have an identical HTTP status and `error.type`, and that error code separates them whenever the response carries one. If it is absent, the message is what tells them apart.

Two 400 responses of type `invalid_request_error` show both cases. One carries the code `api_key_not_restricted_to_organization` and is fixed by creating a new key. Another is recognized by its message, `Compliance API is not enabled for this organization`, and is fixed by enabling the API. Check status and type first, then the code, then the text.